`match.subject_prefix` is a String in a federation rule's match conditions in the Anthropic Terraform provider's `anthropic_federation_rules` data source. It is compared with the `sub` claim of the verified JWT (JSON Web Token). Despite its name, the comparison is exact unless the value ends with `*`, which makes it a prefix match. The provider's documentation gives this placeholder example:

```
repo:my-org/my-repo:ref:refs/heads/main
```